# Worked example: asking for directions at a guesthouse

Maya speaks English and is staying at a guesthouse run by Luc, who speaks French. She has a Max plan and Claude for Android, which gives her live translation, Claude's feature for in-person conversation over one shared phone. It is in beta on Pro, Max, and Ultra plans, and it also runs in Claude for iOS on iPhone only.

Maya opens Claude, starts a chat, and writes, "Help me talk with someone who speaks French." A card with two languages appears. Her own language is already English, because that is what she set for voice mode, and live translation begins from that setting. Had either language been wrong, a tap on it would have let her change it. The choices match voice mode's, since both features support the same languages.

She lets Luc know that AI is translating and that the talk will be saved as text in her chats, places the phone between them, and taps "Start." French, as the other person's language, occupies the top of the screen, and English appears beneath it.

A truck passes while Claude is speaking Luc's directions in English. Maya touches and holds that translation and taps "Read aloud," and Claude says it again. When her travel companion interrupts with a question, she taps the microphone button to mute.

Afterward Luc wants the directions to reuse with other guests. The conversation happened on Maya's phone, so it lives in her chats. To get a copy, Luc asks her to share it with him.